**Concurrency limit on prompt and agent hooks in Claude Code**

Prompt hooks and agent hooks in Claude Code received a concurrency limit in version 2.1.302, released October 16, 2026. At most 12 of them for one event run at a time. The limit delays the extra hooks and does not drop them: any beyond the first 12 wait their turn and then run.